**A `skill_version` item in List Skill Versions**

`skill_version` is the `type` value on the item in the example 200 response of the Claude API's beta List Skill Versions endpoint. In that example, the entry in the `data` array also carries `id`, `created_at` (a timestamp), `description`, `name` and `skill_id`.

```json
{
  "id": "id",
  "created_at": "2024-10-30T23:58:27.427722Z",
  "description": "description",
  "name": "name",
  "skill_id": "skill_01JAbcdefghijklmnopqrstuvw",
  "type": "skill_version"
}
```

The format and length of skill IDs may change over time.